**My manager is wary of building on beta features. Is Claude's Files API still one, as far as PHP goes?**

No, the Files API is out of beta. PHP code reaches it through `$client->files` and sends no beta header. The one condition is the library version: the Anthropic PHP SDK has to be 0.43.0 or newer, so check which release your project has installed before writing against it. An upload then looks like this:

```php
use Anthropic\Core\FileParam;

$file = $client->files->upload(
    file: FileParam::fromResource(fopen('upload_me.txt', 'r'), contentType: 'text/plain'),
);
```

Older code that sends the `files-api-2025-04-14` header was written for the beta period, and new code on 0.43.0 or later can leave it out.